Where users sign in for inference became a matter of one-time consent in third-party (3P) Claude Desktop deployments on 2026-08-06. Version v1.26832.0 covered gateway OIDC, the Vertex OAuth client and workforce identity, Bedrock IAM Identity Center, and the Azure AI Foundry Entra tenant and client. All of them were added to the bootstrap consent prompt. The device-management profile key that pre-accepts them for every user, when its value is `true`, is `trustBootstrapDelivery`.